**Q: WorkOS connector for Claude: how many tools, and what are they called?**

It provides four tools, named in its Claude marketplace listing as follows:

- `list_operations`
- `mutate`
- `query`
- `whoami`

The tool count is small compared with the connector's reach, which covers 300+ operations spanning the WorkOS platform. The listing groups what you can do with the connector under three headings: querying your data, such as organizations and audit logs; taking action, such as creating and updating organizations; and discovering what is available, where Claude lists the supported operations and their inputs and picks the right one for your request.